**How do I get the `ant` command for the Eval-Driven Agent Development workshop? Is it a Homebrew thing?**

On macOS it is. The README for Anthropic's Eval-Driven Agent Development workshop gives this install command for the `ant` CLI:

```bash
brew install anthropics/tap/ant
```

That command is marked as macOS only. For Linux and Windows, the README refers readers to the docs and does not list a command. The workshop needs `ant` at version 1.6.0 or higher, and `ant --version` is its check that the tool is installed. You use the CLI later in the workshop to create the cloud environment and the slide-generating agent from YAML files.